# How to configure single sign-on across several self-hosted Claude Managed Agents deployments

Suppose one identity provider serves two self-hosted Claude Managed Agents deployments: one for everyday coding agents, and one whose workers (the programs that run the agent's tools) reach production systems that only on-call engineers may use.

1. **Turn on single sign-on in both deployments.** It is how callers within a deployment are kept apart.
2. **Map groups to roles.** Assign each group the `developer` or `user` role. Administrators alone keep the server API key.
3. **Narrow the roles by trust level.** In each deployment, give a role only to the callers allowed at its level. For the production deployment, that means the on-call group. Set no `default_role` in either one.
4. **Make `audiences` unique.** Each deployment needs entries that appear in no other deployment's list. The production deployment then refuses a token issued for the everyday one, and the reverse.
5. **Label gateway traffic.** If both deployments send model calls through a model gateway, add a header such as `x-tenant-id` under `inference.headers`, with a different value in each, so the two can be told apart.

**What sign-in does not guard.** The console is a webpage on the server. Anyone who can reach it can load it without a credential, and only actions in it require a sign-in through your identity provider. The two optional listeners follow their own rules: the Prometheus metrics endpoint asks for no credential, and the listener for the egress gateway, an optional proxy between sandboxes and the internet, asks for the gateway's key. Roles also apply only to requests that carry a caller's own token.